Access Transparency records for a platform's Enterprise Frontier Safeguards (EFS) customers go to the platform's Compliance API Activity Feed, not directly to the customers. To trace a record to a customer, read its `user_profile_id`. When that field is missing, match `resource_details.id`, which is the message ID, against the platform's log of message IDs. A record that has neither field doesn't name a customer.